The Claude Tag day-one checklist for bringing Claude into Slack has seven items, completed in order:

1. Pair the workspace.
2. Connect GitHub and the other tools, creating Claude Tag's own account in each.
3. Fund usage, launch, and set limits.
4. Decide who may use it, with the `Who can tag Claude` row on the Claude Tag page.
5. Bind the pilot channel's access.
6. Write the pilot channel's instructions.
7. Run one test task.